**Design note: helper functions keyed on a file ID (Claude Files API, TypeScript)**

*Context.* Several services in our codebase touch files held in the Claude Files API, the Claude API's store for files that messages reference by ID. We want a small shared module on top of `@anthropic-ai/sdk` 0.119.0 or later.

*What the SDK offers.* Management lives in four methods on `client.files`. `list()` enumerates files, `retrieveMetadata(fileId)` describes one file, `delete(fileId)` removes one, and `download(fileId)` fetches content.

*Decision 1: helpers accept a string.* The last three methods all take the file ID as a plain string, for example `"file_011CNha8iCJcU1wXNR6q4V8w"`, so our helpers take `fileId: string` and pass it straight through.

*Decision 2: the download helper owns the byte conversion.* What `client.files.download()` resolves to is a response object and not the bytes. Callers shouldn't each repeat the `arrayBuffer()` step, so the helper reads the content, wraps it in a `Buffer` and writes it to disk.

```typescript
import Anthropic from "@anthropic-ai/sdk";
import fs from "fs";

const client = new Anthropic();

export async function describe(fileId: string) {
  const meta = await client.files.retrieveMetadata(fileId);
  console.log(meta.filename, meta.size_bytes);
}

export async function save(fileId: string, path: string) {
  const response = await client.files.download(fileId);
  const content = Buffer.from(await response.arrayBuffer());
  await fs.promises.writeFile(path, content);
}
```

A caller writes `save("file_011CNha8iCJcU1wXNR6q4V8w", "output.txt")` to get the content on disk, or `describe()` with the same ID when the name and size are enough.

*Limit.* The module can't serve deployments on Amazon Bedrock or Google Vertex AI, where the Files API isn't offered.